**Q: We run a referral program on GrowSurf. My guess is that the GrowSurf plugin for Claude only pulls reports and can't change anything. Is that right?**

No, it goes well beyond reporting. According to its Claude marketplace listing, the GrowSurf plugin lets you use Claude to set up a draft referral or affiliate program, configure rewards and manage participants, all of which change things in the program. Reading analytics is one item on the list, alongside tracking referrals and affiliate sales. The listing also names troubleshooting referral tracking as a use. These are the listing's own claims about the plugin, and the same page notes that Anthropic cannot verify that a developer's tools will work as intended.